`system=shared_system` is the argument that gives every request in a Claude Message Batch the same system prompt in the Anthropic Python SDK. A Message Batch is a set of Messages API requests processed asynchronously. The list is built once. It holds a short instruction block followed by the large document, and the document block carries `cache_control` for prompt caching.

```python
shared_system = [
    {"type": "text", "text": "You are a literary analyst."},
    {
        "type": "text",
        "text": large_document_text,
        "cache_control": {"type": "ephemeral"}
    }
]

params = MessageCreateParamsNonStreaming(
    model="claude-opus-5-6",
    max_tokens=16000,
    system=shared_system,
    messages=[{"role": "user", "content": question}]
)
```